A backend developer at a publishing house is defining a typed model for the reply she gets when asking the Claude API who is in a Workspace. Her first guess was a bare array of people, and her parser rejects the real reply.

The List Workspace Members endpoint returns an object with four top-level fields:

- `data`: an array of WorkspaceMember objects, which are the members themselves
- `first_id`: a string or null
- `has_more`: a boolean
- `last_id`: a string or null

Her model therefore needs a wrapper object that reads the members from `data`. She should declare `first_id` and `last_id` as nullable strings, since either can be null, and `has_more` as a plain boolean. Those three fields support pagination: two are IDs usable as cursors, and `has_more` reports whether more results remain in the requested direction.